The `clearance` skill, invoked as `/ip-legal:clearance` in the ip-legal plugin of Anthropic's claude-for-legal repository, does not file trademark applications. It runs a first-pass triage of a proposed mark and produces a memo of flags. On filing, its own wording is: "Filing is an attorney task; this skill informs the decision to file." Its role ends at supplying information for that decision.